A senior banker has her top candidates for acquiring a specialty chemicals client ranked and approved. What she lacks is a record of whom to call at each one and whether anybody on her team already knows that person.

Contact mapping, Step 5 of the buyer-list skill in the Investment Banking plugin of Anthropic's anthropics/financial-services repository, fills this gap. It covers the Tier 1 buyers, the group that the skill says to contact first. For each of them it records four items. The first is the key decision maker, such as the CEO, the Corp Dev (corporate development) head or a Partner. The second is the relationship status: existing relationship, cold outreach or need introduction. The third is any known preferences or constraints on size, geography or structure. The fourth is the best approach channel.